**File upload or connector? Choosing how to give Claude for PowerPoint outside material**

The Claude for PowerPoint add-in offers two ways to bring in context from outside the deck: uploading files and using connectors. A connector is an integration with a tool such as Google Drive, Notion or Confluence that lets Claude read from and write to that platform directly.

| Question | File upload | Connector |
|---|---|---|
| Where is the material? | In a file such as a research report, data export or internal analysis | In a connected tool such as Google Drive, Notion or Confluence |
| How does it reach Claude? | Through the plus button | Through connectors set up in Claude.ai, which carry over to the add-in |
| What does Claude do with it? | Pulls the relevant information into properly formatted slides | Pulls data from the source to build slides, and can write back to the tool afterward |

**Choose upload** when you have the documents in hand. It is useful for a presentation that draws on multiple source documents, since Claude picks out what is relevant and turns it into slides.

**Choose a connector** when the information already lives in a platform such as Confluence or Notion. If you configured that connector in Claude.ai, it is available in the add-in as well.

**Choose a connector when something has to go back to the tool.** Connectors work in both directions, so once the slides are done, Claude can write to the connected platform.